Priya joined a team whose repository sets `"model": "sonnet"` in its project settings. One afternoon she faced a tangled refactor across a dozen files and wanted Opus for it, but she didn't want to edit a shared file that her teammates rely on.

Claude Code lets her change models from inside the running session:

```text
/model opus
```

The `/model` command overrides a model that comes from project settings, and it does the same for a model that comes from managed settings, the kind an organization's administrators control. The override has a limit, though. When Priya opens a new session in that repository the next morning, the project setting applies again and she starts on Sonnet. If she wants Opus for that new session, she runs `/model opus` once more.